**`.worktreeinclude` in Claude Code**

A `.worktreeinclude` file is how you get gitignored files, such as `.env`, copied into the new git worktrees that Claude Code creates. Add the file to the root of your project. It is used instead of a setting: the `worktree` object in settings.json, with its `baseRef`, `symlinkDirectories`, `sparsePaths`, `bgIsolation`, and `location` sub-keys, is not where you configure this copying.